**`output_behavior` on dream creation in the Anthropic PHP SDK**

`output_behavior` is a setting on dream creation that the Anthropic PHP SDK added in version 0.42.0 (2026-08-13). It selects one of two outcomes: a new memory store is created, or the input store is updated in place. Support for dreaming itself was older, having arrived in the PHP SDK with version 0.37.0 on 2026-07-16.